To locate a prompt caching problem in the Claude Messages API, a developer needs two pieces of information: whether cached tokens were really read, and whether the request differed from the one before it. The first comes from `usage.cache_read_input_tokens` on the response. The second comes from the response's `diagnostics` field, supplied by the cache diagnostics feature when the request names an earlier response in `diagnostics.previous_message_id`. Pairing the two values points to the place that needs investigation.